A summary block that arrives with something in its `encrypted_content` field cannot seed a stored Claude API message thread: the create request gets a response, yet no thread is kept. Threshold compaction (beta, `compact_20260112` edit) might produce such a block when task budgets are turned on. You can keep both features by omitting `thread` from your requests. To keep the thread instead, leave off the header responsible, `task-budgets-2026-03-13`.